# Worked example: resolving one `@Claude` mention

This example applies the inheritance rules in the `config-guide` skill of Anthropic's claude-tag-troubleshoot plugin to a hypothetical organization. Someone mentions `@Claude` in a Slack channel that has a channel agent scope (an overlay for that one channel), in a workspace that has a workspace agent scope (an overlay for all of its channels). Resolution consults the channel scope first, then the workspace scope, then the org-level agent, which always exists, falling back toward it for anything left unset.

| Field | Org-level agent | Workspace scope | Channel scope |
|---|---|---|---|
| Custom instructions | Text A | Text B | Text C |
| Default GitHub repos | Repos 1 and 2 | empty | Repo 3 |
| Default environment | Environment E | Environment F | empty |
| Default model | Model M | empty | empty |
| Identity profiles bound | Profile P | none | Profile Q |

**Custom instructions** are concatenated org, workspace, channel. The result is A, then B, then C, with C appended after its parents' text rather than replacing it.

**Default GitHub repos** are first-non-empty. The channel set a repo, so the list is Repo 3 alone, and Repos 1 and 2 are replaced. Had the channel left the field empty, it would have inherited Repos 1 and 2.

**Default environment** is also first-non-empty. The channel is empty, so the workspace's Environment F applies.

**Default model** follows the same rule. Both narrower scopes are empty, so Model M comes from the org-level agent.

**Identity profiles** are resolved separately, as an additive union. Every profile bound to any scope in the chain applies, so both P and Q do.